When an organization has finished looking at messages that Anthropic flagged and sent to it for review, it reports its conclusion by responding to the compliance review case that records those messages. That step is one-way, because the response closes the case and there is no reopening a closed one. The beta Claude API endpoint for this job is named Respond to Review Case, and its method and path are `POST /v1/compliance/review/cases/{case_id}/respond`.